Suppose an administrator wants Claude Desktop's local Microsoft 365 connector to gain one optional read scope, such as `MailboxSettings.Read`, and lists only that scope. The connector would then stop requesting `Mail.Read`, `Chat.Read` and the other standard scopes, keeping just the always-included `User.Read` and `offline_access`. The list replaces the default, so standard scopes worth keeping have to be written out alongside new read or write scopes. That list is the entry's `scope` field, shown as **Access** in the admin console and the in-app configuration window. It must match what is consented on the app registration.